Does the identity provider publish `/.well-known/openid-configuration` at its issuer URL? If it does, discovery is the matching way for Anthropic to obtain that provider's signing keys when it is registered for Workload Identity Federation through the Claude Admin API. The choice is recorded on the federation issuer, whose ID starts with `fdis_`, in a field shaped as a union that is distinguished by `type`. That field is `jwks`, and the setting for this case is `{"type": "discovery"}`. In the Python SDK it is passed as `jwks={"type": "discovery"}`.